The Compliance API activity `claude_insights_report_sharing_updated` records a change to who a Smart Report is shared with. Sharing has two parts: the organization members who may open the report by link, and whether they may open the rendering that attributes findings to individual members. The change is made by an organization admin or by the delegate who ran the report, meaning a member allowed to run reports on a limited scope.